No single percentage gives the cost of reading cached tokens across Claude models, so an estimate must start from the model in use. The general rate is 10% of base input price. It drops to 5% for Claude Sonnet 5.5, Claude Sonnet 5.6, Claude Opus 5.5, and Claude Opus 5.6, and to 2.5% for Claude Mythos 5.1, Claude Fable 5.1, Claude Mythos 5.2, and Claude Fable 5.2. These are the prompt caching read rates.